`BetaManagedAgentsSessionUsageEvent` is the session usage event in the Claude Managed Agents event stream on Amazon Bedrock (beta). It is a periodic snapshot of two things: the session's cumulative usage and its tracked list cost. Because the usage is cumulative, each snapshot describes the session so far. Clients receive it among the server-sent events from `GET /anthropic/v1/sessions/{session_id}/events/stream`.